**We're already in the Cyber Verification Program. Does that conflict with Enterprise Frontier Safeguards?**

That combination is allowed. Some other Anthropic access programs can't be used together with Enterprise Frontier Safeguards (EFS, in beta), so give your Anthropic account team or Anthropic support a list of the programs your organizations take part in.

EFS has its own eligibility step. It goes only to eligible organizations, and one that Anthropic hasn't approved yet needs to apply first. Approval covers your organization's internal use. Offering EFS to your own customers requires Anthropic to approve your company for that. An organization with HIPAA readiness turned on is excluded.